**When a booking function needs JSON that matches its schema**

Suppose a calendar application exposes a booking function to Claude as a tool and describes the function's inputs with a JSON schema in the request's input parameters. The application reads the model's JSON output and relies on it having the shape that the schema lays out. Tool use, the Claude API feature for integrating external functions into responses, offers a way to make the output follow the provided schema. That option is "strict" mode.